Bukola Fernando starts a slow report tool in one terminal, then runs a quick command against the same server from a second terminal, and it just waits. Later the tool pauses to ask her a question, and her second command is refused outright.

Both behaviors come from how `mcpdo`, the experimental MCP client in `@modelcontextprotocol/inspector`, handles a connection: it runs one call at a time. Commands sent from other shells line up behind the call in flight. When that call is parked on an elicitation (the server asking the user for input), new calls on the connection are refused until the question is answered.

The limit is per connection. A long call on `@reports` doesn't hold up anything else, so Bukola can keep working elsewhere:

```bash
mcpdo @api tools/list
```